A cinema booking bot in Go has a function that counts free seats and returns a plain `int`. The developer wants Claude to be able to call it, and needs to know what shape the function must take.

The tool runner in the Claude Go SDK (beta) runs a handler each time Claude calls the matching tool. A handler accepts a `context.Context` and an input struct, and gives back an `anthropic.BetaToolResultBlockParamContentUnion` plus an `error`. For text, set `OfText` to a pointer to `anthropic.BetaTextBlockParam` and return `nil` as the error. A number should be encoded as a string first.

```go
type SeatsInput struct {
	Capacity int `json:"capacity" jsonschema:"required"`
	Sold     int `json:"sold" jsonschema:"required"`
}

func freeSeats(ctx context.Context, input SeatsInput) (anthropic.BetaToolResultBlockParamContentUnion, error) {
	return anthropic.BetaToolResultBlockParamContentUnion{
		OfText: &anthropic.BetaTextBlockParam{Text: fmt.Sprintf("%d", input.Capacity-input.Sold)},
	}, nil
}
```

Pass `freeSeats` as the third argument to `toolrunner.NewBetaToolFromJSONSchema`, after the name and description.